**Q: When a project or issue gets deleted in Canopy, the API sends back the deleted record, right? I was planning to read it from the response.**

No, it sends back a success flag. In the Canopy build plan from Anthropic's archived `riv2025-long-horizon-coding-agent-demo` repository, the `deleteProject` and `deleteIssue` entries of the endpoint map (`shared/src/endpoints.ts`) declare their response as the inline Zod schema `z.object({ success: z.boolean() })`. Neither returns `ProjectSchema` or `IssueSchema`, so the deleted entity is not part of the response.

```typescript
deleteProject:  { method: 'DELETE', path: '/projects/:id',          response: z.object({ success: z.boolean() }) },
deleteIssue:    { method: 'DELETE', path: '/issues/:id',            response: z.object({ success: z.boolean() }) },
```